An inventory assistant for a furniture retailer checks stock in four warehouses. The developer wants all four independent lookups requested together, so shoppers don't sit through one round trip per warehouse.

The Claude API supports parallel tool use, in which Claude asks for several tool calls in one response. For Claude 4 and later models, a single sentence in the system prompt encourages it:

```text
For maximum efficiency, whenever you need to perform multiple independent operations, invoke all relevant tools simultaneously rather than sequentially.
```

The sentence targets operations that don't depend on each other, which describes the warehouse checks. It raises the likelihood that Claude batches them. The application still chooses how to execute the calls, and independent read-only lookups are usually safe to run concurrently for lower latency.